An image file that is still being written can be rejected by Claude Code as incomplete, damaged, or 0 pixels wide or high. Reading it again later is the fix in that case, and obtaining a fresh copy is the fix when the file is already finished. A related case is an image above the API limit whose pixels Claude Code fails to decode, possibly from damage or an unreadable encoding; saving it again in PNG or JPEG format is the remedy. Both appear as `Unable to resize image` errors.